**Time to first audio in the sentence-by-sentence run**

Time to first audio, as measured in the Claude Cookbook notebook "Low latency voice assistant with ElevenLabs" (published November 24, 2025), is the interval from the start of the Claude request to the arrival of the first audio chunk. In the notebook's sample run, which streamed a `claude-haiku-5-5` reply at low effort to ElevenLabs text-to-speech (`eleven_turbo_v2_5`) sentence by sentence, it came to 1.48 seconds. The Python code computes it from two `time.time()` readings.

```python
sentence_streaming_time_to_first_audio = first_audio_time - start_time
print(f"\n\nTime to first audio: {sentence_streaming_time_to_first_audio:.2f} seconds")
```